cash-flow-snapshot, in Anthropic's Small Business plugin, calculates two timing measures for each accounts receivable (AR) customer, or for each income source in a CSV. Mean payment lag is the average number of days from invoice or transaction date to receipt. Payment variance is the standard deviation of that lag across the last 6–12 payments. The skill uses the variance to set the width of the forecast's confidence band.